**Access Transparency is on for one workspace. Are the others covered?**

*We run Enterprise Frontier Safeguards on Claude Platform on AWS with four workspaces. Also, which key service do we use if we want to manage encryption keys ourselves?*

Don't assume so. On Claude Platform on AWS, Access Transparency, the feature that records access to your data by Anthropic personnel, turns on for one workspace at a time. Having it on in one workspace tells you nothing about the other three, so check each of them.

For keys, use AWS KMS. Customer-managed encryption keys are available with it for Enterprise Frontier Safeguards (EFS, in beta) on Claude Platform on AWS. Attaching a key is permanent and turns off some features, so check which ones first.